An instruction that the primary thread's agent passes to a subagent does not stand in for your intent in Claude Managed Agents (beta). Since your client never posts messages in a subagent's session thread, that thread contains nothing the server reads as your wishes. What can move the server to allow a tool call it would otherwise have denied is your own `user.message` events, under the permission policy named `auto`.